A climbing gym's membership backend is written in Java and built with Gradle. The owner wants Claude to draft the monthly newsletter, and a part-time developer needs to know what goes into the build file before writing any code.

The Anthropic Java SDK is the library for calling the Claude API from Java, and Gradle pulls it in with one line:

```groovy
implementation("com.anthropic:anthropic-java:3.24.0")
```

The coordinate has three parts separated by colons: the group `com.anthropic`, the artifact `anthropic-java` and the version `3.24.0`. With the dependency in place, the newsletter code can create a client through `AnthropicOkHttpClient.fromEnv()` and send requests with `client.messages().create(params)`.

If the gym later reaches Claude through a cloud platform, this line stays, and the platform's artifact, such as `anthropic-java-vertex` or `anthropic-java-bedrock`, is added beside it at the same version.